**Q: stdio MCP server in the Claude Agent SDK: what is it, and when do I pick it?**

A stdio server is a local process that exchanges messages with your agent through standard input and standard output (stdin/stdout). Pick it for any MCP (Model Context Protocol) server that you run on the same machine as your Agent SDK application. The filesystem server started with `npx @modelcontextprotocol/server-filesystem` is one example. The usual sign is that the server's documentation gives you a command to run instead of a URL. Cloud-hosted servers and remote APIs are a different case, and the Claude Agent SDK reaches those over HTTP or SSE.